To put one deadline on a Claude API call from Go, retries included, give the Anthropic Go SDK a context made with `context.WithTimeout`. That clock keeps running across retries and never resets. When the goal is instead to cut off each individual attempt, the tool is the request option `option.WithRequestTimeout()`. The two can be combined, as below, where `params` is an `anthropic.MessageNewParams` value:

```go
// Budget for the entire call
ctx, cancel := context.WithTimeout(context.Background(), 5*time.Minute)
defer cancel()

// Budget for each attempt
message, err := client.Messages.New(ctx, params, option.WithRequestTimeout(20*time.Second))
```